# How to change an agent's configuration for a single session

With Managed Agents in the Claude API (beta), a saved agent can be adjusted for one session while the saved definition stays as it is. The mechanism is the `agent_with_overrides` form of the `agent` parameter on `POST /v1/sessions`.

1. Set `type` to `"agent_with_overrides"` and give the agent's `id` (1 to 128 characters).
2. Add `version` to use a specific agent version, or leave it out to use the latest.
3. Include only the fields to be replaced: `model`, `system`, `tools`, `skills` or `mcp_servers`.

```json
{
  "agent": {
    "type": "agent_with_overrides",
    "id": "AGENT_ID",
    "version": 3,
    "model": "claude-opus-5-5",
    "system": "Answer in short bullet points.",
    "mcp_servers": []
  },
  "environment_id": "ENVIRONMENT_ID"
}
```

Each field that is sent takes the place of the agent's value for this caller's use, and the agent resource itself is not modified.

The request above swaps the model by string; a `model_config` object is also accepted, and omitting `model` keeps the agent's own. It replaces the system prompt, which may be up to 400,000 bytes of UTF-8 text. Sending `"system": null` would clear the prompt, whereas leaving `system` out would preserve it.

The three list fields need the most care, because they replace and never merge. Whatever array is sent for `tools`, `skills` or `mcp_servers` becomes the entire list. The empty `mcp_servers` array here therefore removes every MCP server for this session, while `tools` and `skills`, being absent, keep the agent's values.